**Getting started with Claude Tag**

Claude Tag starts with adding @Claude to a channel and seeing what it can read there. A team can go on to larger jobs, such as connecting a tracker to a project channel and having Claude turn call transcripts into notes and tickets. An Introduction to Claude Tag course is available for learning more about the product.